The `issuer_url` on a Workload Identity Federation issuer for the Claude API has to equal the `iss` claim of the JWT-SVID (SPIFFE identity token) that Idira Secure Workload Access issues, down to a trailing slash. Provided `iss` really holds the SWA trust domain's issuer URL, copying it exactly into `issuer_url` repairs an exchange that was rejected with a `401` `authentication_error` whose reason, on the Claude Console's Authentication events tab, reads `jwt_issuer_mismatch`.